**Amazon S3 or Google Cloud Storage for EFS buckets**

Amazon S3 and Google Cloud Storage are the two providers with setup steps for customer-owned storage, the bucket of your own that Enterprise Frontier Safeguards (EFS, beta) requires on Claude Platform. Each provider has its own steps. On either one, workspaces can use the bucket only once **Test setup** passes. When the Claude Console doesn't let you select the bucket while you create a workspace, look at that test result first.